**Limiting whose requests get retained for 30 days**

To enable 30-day retention without capturing requests from people who signed in to an app with a Claude Console account and never chose a workspace, apply the setting somewhere those requests don't land. The same move is called for when the Claude Console shows that retention for their fallback destination is managed at the organization level. In both situations, the workspace to avoid is the default workspace.